**Letter to a new teammate: when our agent may send email**

Welcome to the team. You will maintain the loop that executes `send_email`, a tool we declare with `strict: true` so that the Claude API holds its input to the schema. The agent runs on Claude Opus 5.6 and streams. An email cannot be unsent, so please keep one rule: execute tools only when `stop_reason` is `tool_use`, and on a stream only after `message_stop`.

Seeing a `tool_use` block is not enough. The final message that an SDK stream helper assembles can end with such a block while its input is incomplete, for example a body that stops mid-sentence.

You will meet one stop reason in particular. When the output of Claude Opus 5.6 or Claude Sonnet 5.6 never matches the schema, the response is a billed HTTP 200 with `stop_reason: "schema_enforcement_failed"`. We throw that response away whole. Its `content` can be empty, its JSON can be cut short, and tool calls inside it must not run.

Some SDK conveniences bypass the rule. Older versions of the Tool Runner (beta) can execute an incomplete call, which is why we update the SDK. Updating does not cover everything: in current releases, `generate_tool_call_response()` / `generateToolResponse()` still runs that call, and so does adding the turn with `pushMessages()` or `setMessagesParams()`. Check `stop_reason` before using any of them.

A last point concerns good responses. A successful response can hold fewer calls than Claude made, so if a user asked for three emails, count the calls that you received rather than assuming three.